The workspace with 30-day retention is one of two that a Claude Platform vendor needs when its customers (end customers) apply to Anthropic for zero data retention (ZDR). It serves every end customer that Anthropic hasn't approved, while a second workspace with ZDR serves the approved ones. Until approval arrives, all of an end customer's requests to the models covered by the vendor's Platform Zero Data Retention terms go through the 30-day workspace.